`--format`, `--transform` and `-r` are the three global flags that control what the Anthropic CLI (`ant`), the shell tool for the Claude API, prints for a successful response. `--format` sets the output format. `--transform` runs a GJSON path, an expression that selects fields from JSON, against the response. `-r`, or `--raw-output`, drops the quotes when the transformed result is a string, following jq semantics. Combining the last two captures a single scalar:

```sh
AGENT_ID=$(ant beta:agents create --name "My Agent" --model '{id: claude-sonnet-5-6}' \
  --transform id -r)
```